# Reference: buttons that get Claude for Outlook moving again

When setup of the Claude for Outlook add-in stalls, several buttons offer a way forward. Each suits a specific situation.

**"Start over", "Continue in browser", "Log in".** These sign you in again from the Claude pane after you upgrade from the Free plan, which does not include the add-in. Use "Start over" for an expired sign-in code and "Continue in browser" while the code still shows. New Outlook on Windows words the latter as "Continue in a new window".

**"Continue without mailbox access".** This lets you use Claude on the open email while you wait for your Microsoft 365 administrator to approve access or assign you. The other features remain off until the administrator acts.

**The warning button.** It sits in the row with the + button at the message box. After you have continued without mailbox access, it offers the same link or request for your administrator, plus Retry for once they have acted.

**Where approval cannot help.** A setup screen reading "This Outlook client doesn't support Microsoft Graph sign-in" means the client cannot run triage, search, or free/busy lookups. Those need Outlook on the web or an update to a current Microsoft 365 subscription version. Continuing without mailbox access still allows reading and drafting on the open email, unless your organization requires a sensitivity label check.

**Try again on "Can't check this email's label".** If that screen carries the same Microsoft Graph message, the required label check cannot run on this client. Try again will not help, and no continue option exists. Update Outlook or use Outlook on the web for that email.